Hannah leads a small team comparing Claude models for a code-review bot. Her test script, built on version 0.72.0 of her Anthropic library, is older than several models she wants to try, and she needs to know how far to upgrade.

The Anthropic TypeScript SDK (anthropic-sdk-typescript) added them in this order:

- 0.73.0 (2026-02-05): Claude Opus 4.6 and adaptive thinking
- 0.74.0 (2026-02-07): fast mode enabled for `claude-opus-4-6`
- 0.75.0 (2026-02-17): `claude-sonnet-4-6`
- 0.84.0 (2026-04-07): `claude-mythos-preview`

Comparing Claude Opus 4.6 in fast mode against `claude-sonnet-4-6` calls for 0.75.0 or later. Fast mode came two days after Opus 4.6 itself, so 0.73.0 includes the model without it. Adding `claude-mythos-preview` to the comparison raises the minimum to 0.84.0.